**I always assumed that when my remote MCP tool sent back an image through the MCP connector, Claude was looking at it all along. Was I wrong about that?**

You were. Before the beta change that Anthropic's Claude changelog announced on December 18, 2026, Claude couldn't see an image returned by a tool on a remote Model Context Protocol (MCP) server through the MCP connector on the Messages API. What Claude got was only a line of text saying that the tool had returned an image. If your tool returned a chart, Claude was told that an image had come back but had no view of the chart. Under the beta, the MCP connector passes the image itself to Claude.